**We run a scheduled job that rotates the observability API key stored in our Claude OpenTelemetry destination's headers. What should the job authenticate with?**

Have it send an `org:admin` token for a service account with the admin role, and keep API keys out of it. For destination changes, the Claude API rejects a Console Admin API key every time and rejects other API keys by default.

The failure is delayed, so it's worth understanding. A destination is the saved OTLP endpoint plus the headers that the API uses to authenticate when it delivers spans. When the API refuses your job's key, the update doesn't happen and the old credentials stay in those headers. Once your observability platform revokes the old credentials, deliveries to that destination start failing.